**Claude Desktop 20.12914.0 or earlier and Git LFS files**

Claude Desktop 20.12914.0 or earlier matters when diagnosing a marketplace plugin with files in Git Large File Storage (LFS). A device that fetched the marketplace with one of those versions can still have the full file, whereas Claude Desktop on 3P otherwise installs a placeholder for a file stored in LFS. As a result, the plugin can work on an administrator's own device and fail for other users.